**A climbing gym's route-setting rules need a home**

Years of lessons about hold spacing, grade labels and wall rotation sit in a shared document at a climbing gym. A developer building a planning helper on `claude-haiku-4-5-20251001` wants that knowledge packaged properly and asks where the packaging happens.

This is a job for a custom Agent Skill, which bundles domain expertise and organizational knowledge as instructions, metadata and optional resources. Three routes exist for setting one up:

1. Create it in Claude Code.
2. Upload it through the Skills API.
3. Add it in claude.ai settings.

Since the planning helper calls the Messages API, uploading through the Skills API is the fitting route, after which requests name the Skill by `type` and `skill_id` in `container.skills` and include the code execution tool. A head setter who only chats in claude.ai would use the settings route instead.